**Q: My understanding is that recurring jobs in Claude for small business get configured one time and then run without me prompting them. Is that accurate?**

Yes. In Anthropic's Claude for small business, tasks such as follow-ups, overdue invoices and reorders are set up once and then run on the schedule you choose, with Claude keeping track of them. The Monday brief is one example. That workflow delivers a summary in Slack at 6:30 every Monday without being asked, and it highlights your cash, your weekend sales, the week ahead, and the one thing that needs your attention that day. You still choose how often Claude asks for approval.